# Two routes to a month of tagged spend in Claude Enterprise

Claude Enterprise can report spend by tag, meaning a category like `cost_code` with values like `CC-1042`. The figures are available on a settings page and through the Analytics API, which is in beta.

| | Spend by tag page | Analytics API cost report |
|---|---|---|
| Access | Primary Owner, Owner, or custom role with Analytics view and Billing view | Analytics API turned on, key with `read:analytics` |
| Choosing the tag | "Group by" menu | `group_by[]` parameter |
| Choosing dates | "Period" menu, data through end of yesterday (UTC) | `starting_at` and `ending_at`, up to 31 days per call with daily buckets |
| Output | On screen or "Export CSV" | Up to 1000 rows per call |

The page, found at Organization settings > Spend > Usage > Spend by tag, suits a person looking at the numbers. It shows how each value divides between projects and chats and sessions, and a "Product" menu narrows the view further. Its amounts come after the discount and before credits, and past months can still change. Usage covered by seats is not counted, so a project run mostly on seats may look nearly free.

The API suits a system that collects the numbers on a schedule. This request groups a month of project spend by day:

```
GET /v1/organizations/analytics/cost?starting_at=...&ending_at=...&time_bucket_width=1d&group_by[]=tags.claude_project[cost_code]&limit=1000
anthropic-version: 2026-10-21
anthropic-beta: analytics-usage-cost-2026-08-24
```

Its amounts are in cents, fractions of a cent included, with the discount already applied. When `has_more` is true there are further rows, and stopping early understates the total.

Neither route is guaranteed to match the invoice.